`metadata.user_id` accompanies every model call from a self-hosted Claude Managed Agents server on `anthropic`, on `foundry`, or on `gateway` with `format: anthropic-messages`. Its value is the one identifier in `inference.metadata.user_id` (`CMA_INFERENCE__METADATA__USER_ID`), which the startup log prints. With nothing set, the value is the label `cma-server`. No option turns the field off, and a provider or proxy that rejects it causes every model call to fail.